**We run a summarizer on Amazon Bedrock through the Messages API and the answers cost more than we'd like. Can I tell Claude to spend fewer tokens, and does my model choice matter?**

Yes to both. The effort parameter trades thoroughness for token efficiency, and you set it on the request as `output_config.effort`. For Messages API calls on Amazon Bedrock, eleven models support it:

- Claude Fable 5.1 and Claude Fable 5
- Claude Mythos 5.1 and Claude Mythos 5
- Claude Opus 5.5, Claude Opus 5, Claude Opus 4.8 and Claude Opus 4.7
- Claude Sonnet 5.5 and Claude Sonnet 5
- Claude Haiku 5.5

Amazon Bedrock (bedrock-runtime) is a separate entry with its own model list, so confirm which of the two you are calling.